**Token-counting requests missing from the message stream**

A cost tracker that reads the message stream of a Python Agent SDK session will miss one group of API calls: the several token-counting requests that Claude Code makes to build a context usage report. On the Anthropic API, there is no charge for token counting. The calls are made to fill in the `ContextUsageResponse` payload returned by `ClaudeSDKClient.get_context_usage()`.